**Questions about the wait tool in Claude's async tools**

Async tools on the Claude Messages API let an application acknowledge a slow custom tool call with `status: "running"` and deliver the outcome later. Claude Opus 4.8 and newer models support them, and they need no beta header of their own.

*What goes into `tools`?* The wait tool is declared next to the custom tools:

```json
"tools": [
  {
    "name": "run_tests",
    "description": "Run the test suite of one package. A run takes minutes.",
    "input_schema": { "type": "object", "properties": { "package": { "type": "string" } }, "required": ["package"] }
  },
  { "type": "wait_20261101", "name": "wait" }
]
```

*Does `run_tests` need a flag?* It does not. Its `name`, `description` and `input_schema` are those of any custom tool.

*What does a wait call look like?* It is an ordinary `tool_use` block with an empty input. On `claude-opus-5-6`, for example, a `text` block can come before it in the same assistant message:

```json
[
  { "type": "text", "text": "The tests are running." },
  { "type": "tool_use", "id": "toolu_02", "name": "wait", "input": {} }
]
```

*Who answers it?* Your application does, once the work is done. One `user` message then carries two `tool_result` blocks, the first for the wait call and the second for the original `run_tests` call, whose ID here is `toolu_01`:

```json
[
  { "type": "tool_result", "tool_use_id": "toolu_02", "content": "A result arrived." },
  { "type": "tool_result", "tool_use_id": "toolu_01", "content": "227 passed, 1 failed: test_login" }
]
```

*Can the SDK's tool runner handle this?* It cannot. It answers a wait call with its error for an unknown tool, such as `Error: Tool 'wait' not found`, so write the loop yourself against the Messages API.